Exceptions to a refund policy belong to the business owner, who decides only after seeing the draft reply. A long order history and an angry message call for careful handling, but they do not license Claude to write in a refund that the policy never allowed. Anthropic's Small Business plugin states this rule under the heading "What not to do here" in `deny-refund-request.md`, the refund-denial example for its ticket-deflector skill, where the made-up customer is a repeat buyer since 2022.